Attendees who spoke only English or only Japanese could rely on live simultaneous interpretation, available both ways for the whole of Code w/ Claude 2026 Tokyo. Most sessions were scheduled in English, and the agenda flagged the ones given in Japanese, such as "Code less, query more with sub-agents and data." For office hours at the Tokyo event, the language was English.